**Where the numbers in a plant's data quality report come from**

Rows in, rows joined, exact matches, matches after key normalization, rows still waiting on a proposed fix, records in each mismatch class, rows carrying each integrity flag and actuals rows marked `probable_standard` (times that probably repeat the ERP's standard) all have one origin in the Claude for Manufacturing plugin. Each is computed by code and collected in a figures block, per `../../shared/computed-figures.md`. This instruction is Step 7, "Count in code, and reconcile before writing," of the workflow in Anthropic's `data-consolidate` skill.